**Q: I've limited our Claude Tag connector to the right host, but the API key can still delete things. Can I let Claude read without letting it send DELETE requests?**

You can, provided the credential has an allow rule. Allowed websites aren't the tightest limit on a saved Claude Tag credential. Open the connector's page (under **Claude's access**, on the **Claude's connectors** tab in **Organization settings > Claude Tag**) and find the credential in the **Access from** table, which lists each credential Claude holds for that service. Open the **⋮** menu on its row and select **Edit**.

Where the credential has an allow rule, the **Edit connection** dialog lets you restrict it by HTTP method and by path. Permitting `GET` while refusing `DELETE` is exactly the kind of limit it supports.